**Q: My coding assistant needs a map of the Claude Platform docs. I figured I'd have to compile the index myself, since the docs are only made for humans. Right?**

That belief is mistaken, because an index for models already exists. The Claude Platform publishes a file named llms.txt at https://platform.claude.com/llms.txt. It is an LLM-optimized index of the documentation, where LLM stands for large language model.

Keep in mind that llms.txt is an index. If you want your assistant to read a concise guide to the Claude API, the matching resource is the "API primer for Claude ingestion" at https://platform.claude.com/docs/en/claude_api_primer, which is meant for ingestion by Claude.